**rule of thumb for when a human-in-the-loop Claude app should pay for the 1h cache?**

Switch once about 1 gap in 20, or more, lasts between 5 minutes and an hour, provided few gaps go past an hour. That is the any-model rule for the 1-hour prompt cache duration, and it typically describes a loop that waits on a person between turns.

The threshold has slack built in. Worked out from token counts, the break-even sits near 1 turn in 30 on Claude Sonnet 5.5 and Claude Opus 5.5. Model-specific rules take precedence, though: on Claude Fable 5.2, Fable 5.1, Opus 5.5 and Sonnet 5.5, keeping the 5-minute cache warm with keep-alive requests can be cheaper.